**I just saved a change to our Claude Code managed settings in the claude.ai console. How long until people get it, and does everyone have to restart?**

A restart isn't required. Claude Code fetches server-managed settings from Anthropic's servers at startup and then refreshes them hourly while a session is running. Once you save, each client receives the update at its next startup or on its next hourly polling cycle.

In practice, a developer who launches Claude Code after your save gets the new configuration at that launch, and one who stays in a session picks it up at the hourly refresh. Server-managed settings are a feature of Claude for Teams and Claude for Enterprise plans.